**Moving an agent's tools to your own infrastructure**

Shifting tool execution from Anthropic's containers to your own machines doesn't call for a new agent in Claude Managed Agents (beta), because the model, prompt, and tools are set on the agent. What changes is the environment ID that new sessions and deployments reference. To get that ID, you create an environment of a different kind: a `self_hosted` environment.